On her first test of shared browsing for a hotel booking site, Amara gets a rejection instead of a session. The Zoom Cobrowse SDK reports `Invalid token` with code `124`, and she has to decide what to inspect first.

The Cobrowse authorization reference in the partner-built Zoom plugin, part of Anthropic's knowledge-work-plugins repository, says to validate the claim names first. Claims are the named fields in the payload of the JWT (JSON Web Token) that authenticates a customer or an agent. The reference describes Cobrowse token validation as strict, so the names have to match exactly.

Amara compares her payload against the six expected names: `user_id`, `app_key`, `role_type`, `user_name`, `iat` and `exp`. The reference specifically warns that the identifier claim is `user_id` and not `user_identity`. She also looks for unrecognized custom claims, which it says to avoid unless Zoom docs explicitly support them for her SDK version.